**Q: My Zoom Video SDK call on Windows returned error 2. That means I passed a bad window handle, doesn't it?**

No, a bad HWND or a NULL pointer is the common cause of code 7, Invalid_Parameter. Code 2 is Internal_Error, and its common cause is that video isn't ready or that you subscribed too early. The quick reference of Zoom Video SDK for Windows error codes in the partner-built Zoom plugin (anthropics/knowledge-work-plugins) lists five entries:

| Code | Name | Common cause |
|---|---|---|
| 0 | Success | - |
| 1 | Wrong_Usage | Calling a method in the wrong state |
| 2 | Internal_Error | Video not ready, subscribing too early |
| 7 | Invalid_Parameter | NULL pointer, bad HWND |
| 8 | Call_Too_Frequently | A `Sleep()` is needed between calls |

For error 2, the plugin's reference says to subscribe in `onUserVideoStatusChanged` rather than `onUserJoin`.